On Cloud Functions, a Python support-ticket tagger needs a Google-signed proof of identity before it can reach the Claude API. Its developer has been building raw HTTP requests to the metadata server and would like something shorter.

For Workload Identity Federation (WIF), which trades that identity token for a short-lived Claude API access token, the Anthropic Python SDK accepts a token provider: a function returning a fresh identity token. Google's Python auth modules make it brief:

```python
import google.auth.transport.requests
import google.oauth2.id_token

AUDIENCE = "https://api.anthropic.com"


def fetch_google_identity_token() -> str:
    request = google.auth.transport.requests.Request()
    return google.oauth2.id_token.fetch_id_token(request, AUDIENCE)
```

The second argument of `fetch_id_token` is the audience, here `https://api.anthropic.com`, the same value set as `audience` in the federation rule that matches tokens at Anthropic. The function is passed as `identity_token_provider` to `WorkloadIdentityCredentials`, imported from `anthropic`, and the SDK calls it again before expiry.